A JWT sent for exchange into a Claude API token is never tried against an issuer's rules until one happens to match. Even when an identity provider has many rules attached, Anthropic checks only the match criteria of the one the client selected. For that reason, a Workload Identity Federation exchange request specifies the federation rule to apply, and rules are looked up by ID.